Among the managed IAM policies for Claude Platform on AWS, `AnthropicFullAccess` alone contains the actions of the Safety Cases API, the interface a team uses to review messages that automated safety monitoring flagged. Those actions use the `aws-external-anthropic` prefix:

```text
RevealAccountComplianceReviewCases
RevealAccountComplianceReviewNotices
RevealAccountComplianceReviewItem
RespondToAccountComplianceReviewCase
```

Other managed policies, such as `AnthropicReadOnlyAccess`, leave all four out. A principal should receive these actions only if it is trusted with every Safety Case and every flagged message in the organization.